A furniture manufacturer's sales assistant runs on the Claude API, and its ticket system sets due dates by counting business days from when someone first opens a ticket. Applied to Anthropic's investigation requests, that rule gives dates that are too late.

Enterprise Frontier Safeguards (beta) on Claude Platform allows 7 calendar days to respond to a Safety Case, as these requests are called. Weekends count, and the clock starts at the file's `created_at`, the UTC time when Anthropic sent the case. In Python:

```python
from datetime import datetime, timedelta

created_at = "2026-11-23T18:42:07Z"  # from the Safety Case file
sent = datetime.strptime(created_at, "%Y-%m-%dT%H:%M:%S%z")
deadline = sent + timedelta(days=7)
```

If there's no valid response in that time, the case closes and its `status.reason.type` is `window_ended`. The ticket's due date should come from `created_at`, not from `updated_at` or the time the ticket was opened.